What `model_context_window_exceeded` offered, when Anthropic introduced it on September 29, 2025, was one less calculation. It was a new stop reason on the Claude API. With it in place, a developer could request the maximum possible tokens and leave the size of the input uncalculated beforehand. The value is spelled exactly as follows:

```
model_context_window_exceeded
```